**Q: I heard the advanced Claude Code workshop teaches ways to make Claude follow my rules reliably, so I can let it run more on its own. Is that accurate?**

That matches how Anthropic describes it. "Guardrails you can trust," one of the topics in the "Claude Code: Advanced" workshop, covers two Claude Code features: permission modes and hooks. Anthropic says these enforce your rules deterministically. The stated purpose is greater autonomy for Claude, or in Anthropic's phrasing, so that "you can hand Claude more rope without holding your breath." The workshop is intended for people who already use Claude Code every day.